**Q: I turned off scheduled tasks for our organization in Claude Desktop, but a colleague still sees Scheduled in Cowork and Routines in Code. Did my policy fail? Are her tasks running?**

The policy is working, and her tasks do not run. Claude Desktop v18.19841.1 (2026-12-01) changed what people see when the managed configuration key `scheduledTasksEnabled` is `false`. From that release, Scheduled in Cowork and Routines in Code stayed available while a person had tasks saved on the computer.

Each page lists those saved tasks with only a Delete button. Your colleague can remove her tasks from there, but they still do not run while the key is `false`.